Unblinding Procedures, part of protocol Section 6.4 in the clinical-trial-protocol skill from Anthropic's anthropics/healthcare repository, applies to blinded trials and covers two cases. Emergency unblinding is permitted in a medical emergency that requires knowledge of the treatment; it is done through a 24/7 phone line or a break-the-seal envelope and must be documented. Planned unblinding occurs after database lock or after the primary analysis. Claude must also specify whether a participant continues or discontinues after emergency unblinding.